After comparing a new piece of regulatory guidance with her company's AI practices, Hannah, an AI governance lawyer at a software company, finds that nothing needs to change. She is tempted to tell her manager so in one message and skip the write-up.

Claude is told to write it up anyway. Under the reg-gap-analysis skill in Anthropic's claude-for-legal repository, the document gets produced even when the conclusion is "no gaps, we're compliant." The skill gives two reasons. First, the document is useful evidence that the team actually looked. Second, it serves as a baseline when the regulation is later amended, so Hannah can start from a record of where things stood.

The result is saved as a dated markdown file, and its "Already compliant" part lists the requirements whose gap was None.